**Q: How do I keep track of our AI systems under the EU AI Act with Anthropic's legal plugins?**

Use the inventory command in `ai-governance-legal`, the AI Governance Plugin in Anthropic's claude-for-legal repository:

```
/ai-governance-legal:ai-inventory [list | add | edit | classify | show]
```

It manages an EU AI Act inventory on a per-system basis, with five subcommands: list, add, edit, classify and show. For each system, the inventory tracks two things. One is the risk tier. The other is the role, which can be provider, deployer, importer, distributor, authorized rep or product manufacturer. Like everything the plugin produces, the output is a draft for attorney review rather than a legal conclusion.